`/teleport` and `claude --teleport` gained a warning in Claude Code 2.1.311. It appears when a compacted cloud session loads from its last compaction, which means the messages that the compaction summarized aren't in the local copy. In the same release, `claude purge` was changed to say that it deletes data only on this computer, not anything stored by Anthropic.

```
claude --teleport
claude purge
```